**The `diagnostics` request object**

The `diagnostics` object opts a Claude API request into cache diagnostics, which compares a request with its predecessor on the server and removes the need to log payloads. It belongs on every request in the conversation. The first request has no predecessor and sends null:

```json
"diagnostics": {"previous_message_id": null}
```

Each later request supplies the `id` of the response just before it:

```json
"diagnostics": {"previous_message_id": "<previous response id>"}
```

Not every platform offers the feature, so confirm availability first.